# Four mistaken beliefs about flagged messages

Anthropic sends an organization a Safety Case to investigate, and the case lists flagged messages that the Safety Cases API can return. The API is in beta and belongs to the Compliance API. Reviewers new to it often arrive with these assumptions.

**"The message will be there for as long as the case is open."** It won't. Every read reports an expiry time in `content_expires_at`, which falls no more than 28 days after the message's own `created_at`. An open Safety Case adds nothing to that time, and a message can stop being readable even sooner. Read and save each flagged message when the case arrives.

**"What I read is exactly what was sent."** Anthropic alters the stored content in four ways. Thinking blocks are removed, MCP server tokens are redacted, and some URLs are shortened to their host. An image or a document can also be replaced with resized images or a placeholder.

**"Every message names its sender."** The `actor` field carries one sender at most. When Anthropic recorded no sender, the field is `null`.

**"An email address tells me who typed the prompt."** On Claude Platform, a message sent with a personal key or a user's sign-in gets a `user_actor`, which holds the account's `user_id` and `email_address`. That identifies the account, not the person who wrote the prompt. The address may also be missing: it is always `null` in an organization without a parent organization, and other organizations can see `null` too. To find the author, look up the message ID in your own logs.